The `event_deltas[]` query parameter opts a Claude Managed Agents (beta) stream connection in to live previews of the agent's response text, but timing matters. If the connection is opened after a model request has already started, it receives no `event_delta` events for that in-flight event. In the Python SDK, the usual pattern opens the stream first and sends the user message from inside it:

```python
with client.beta.sessions.events.stream(
    session.id, event_deltas=["agent.message"]
) as stream:
    client.beta.sessions.events.send(
        session.id,
        events=[
            {
                "type": "user.message",
                "content": [
                    {"type": "text", "text": "Describe the repo in one sentence."}
                ],
            },
        ],
    )
```